**Omitted root certificates and TLS connections**

emSign ECC Root CA - G3, emSign Root CA - C1, emSign ECC Root CA - C3 and AAA Certificate Services are root certificates that both images of the Claude Managed Agents Kubernetes sandbox recipe omit from their trust store. As a result, a program in either image cannot make a TLS connection when two conditions hold together: the program reads the image's trust store, and the remote service's certificate chain ends only at one of those four roots.